**Q: Halfway through an eval hill-climb on my Claude app, I can see we'll overshoot the budget. Is it OK to quietly run fewer cases in the later rounds?**

No. The default is to run the same case set in every round, and the set should never be silently cut down to fit a budget. The person who approved the spend approved a specific number of rounds, reps and cases, and those numbers must be what you actually run. If a later change to the reps or to the data split pushes the total above the approved ceiling, raise it before you proceed. Trimming cases is a legitimate way to save money when it's offered and chosen openly; making the cut without telling anyone is what's ruled out.